**Can I pass `anthropic-ratelimit-tokens-reset` straight to my sleep function, as I do with `retry-after`?** *Both Claude API headers seem to say "wait this long."*

No, because they hold different kinds of values. `retry-after` is a duration: the number of seconds to wait until you can retry the request. The `-reset` headers name a point in time, written as an RFC 3339 timestamp, at which the limit is fully replenished.

That format applies to `anthropic-ratelimit-requests-reset`, `anthropic-ratelimit-tokens-reset`, `anthropic-ratelimit-input-tokens-reset` and `anthropic-ratelimit-output-tokens-reset`. Parse each one as a date and time. Note too that a reset time marks full replenishment: the Claude API uses a token bucket, so capacity refills continuously up to your maximum instead of returning all at once at a fixed interval.